**A preflight check in Python for Claude Messages API requests with search results**

A `search_result` block hands Claude a piece of retrieved content with a `source` and a `title`, so that answers can cite it. The Messages API refuses several arrangements of these blocks, and a short function can detect them before a request is sent. This one inspects a `messages` list built from plain dictionaries.

```python
def preflight(messages, web_search_enabled):
    problems, found = [], []
    for message in messages:
        if isinstance(message["content"], str):
            continue
        for block in message["content"]:
            if block["type"] == "search_result":
                found.append(block)
                if message["role"] == "assistant":
                    problems.append("search result in assistant message")
            elif block["type"] == "tool_result" and isinstance(block.get("content"), list):
                hits = [b for b in block["content"] if b["type"] == "search_result"]
                found.extend(hits)
                if hits and len(hits) != len(block["content"]):
                    problems.append("mixed block types in tool result")
    if any(b["type"] != "text" for r in found for b in r["content"]):
        problems.append("non-text block inside search result")
    flags = {r.get("citations", {}).get("enabled", False) for r in found}
    if len(flags) > 1:
        problems.append("citation settings differ")
    if web_search_enabled and False in flags:
        problems.append("web search needs citations on")
    return problems
```

Each message corresponds to a platform rule:

1. Search results belong to the user side, either directly in a user message or inside a tool result. An assistant message that carries one is rejected.
2. A `tool_result` with one `search_result` block must consist of `search_result` blocks only, or a validation error comes back. The fix is to move the extra wording into a text block in one result's `content` array, where Claude can also cite it.
3. A search result holds text and nothing else: no images, no other media.
4. Citations are off unless `"citations": {"enabled": true}` is set, which is why the code reads a missing field as `False`. A request with some results on and some off fails.
5. Uniformly off is normally acceptable, but not when the web search tool is enabled in that request. Every block must then have citations on.